A regional bank's security team already uses Claude under one tier of approved cyber access and has just been approved for a second one. Their compliance lead ticked off a checklist during the first onboarding and assumes that one-time effort covers everything.

It does not. Anthropic's Cyber Verification Program (CVP) Security Requirements are tied to each access level a customer holds, which the program calls an "Access Level". Defense Access and Red Team Access are two such levels, and each has its own rules on top of those for all levels. The bank must meet the requirements for both levels and keep meeting them over time, since the obligation is to meet and maintain. The rules cover the Approved Users, meaning the people approved to use the access, and the Granted Workspaces, meaning the workspaces the grant covers.